**Long Claude API conversations are getting tight on space, so I'd like to wipe old reasoning. Will that hurt my prompt caching?**

It will. Claude's thinking counts against the context window, so old reasoning is a fair place to look, but some changes invalidate the prompt cache when thinking is in use.

Thinking block clearing removes thinking blocks from earlier turns. Claude loses that reasoning, and the cache misses from the first cleared block. Prompt caching, by contrast, bills earlier turns, thinking included, at the cache read rate, which differs by model. To keep the cache matching, leave the thinking settings the same from request to request. Weigh the room you would gain against the lost reasoning and the cache misses.